Get Slack Channel is a beta Claude API endpoint that returns one Claude Tag Slack channel and its settings.

```
GET /v1/organizations/claude_tag/slack_channels/{id}
```

By default `settings` holds what the channel itself stores, and a null there means the setting is not set on the channel and is inherited. With `include_inherited=true`, `settings` holds what applies once the settings levels above the channel are taken into account. That request fails with 503 rather than resolve against a settings level that could not be read.